**Typing into a field in a Claude Code mod test, with or without Enter**

*I'm building a little notes pane as a mod. When my test calls `ui.input`, the note gets submitted right away. I also want to check what happens mid-typing, and with several lines of text. Possible?*

Both are possible. On the handle from `$.ui.mount`, `input` types the text into the `Input` with the given key and then presses Enter, which explains the submit you see. Add `kind: 'change'` and it types without submitting. If the field has `rows`, the text may contain `\n`.

```typescript
// Types and presses Enter
await ui.input({ key: 'new-note', text: 'buy milk' })

// Types only
await ui.input({ key: 'new-note', text: 'buy milk', kind: 'change' })

// For an Input that has rows
await ui.input({ key: 'new-note', text: 'buy milk\nbuy eggs' })
```